**`defaultEnabled: false` for Claude Code plugins**

`defaultEnabled: false` is a declaration that Claude Code plugins have been able to make since version 2.1.154, either in `plugin.json` or in a marketplace entry. Users enable such a plugin with `/plugin` or from the command line:

```bash
claude plugin enable
```

Dependencies of enabled plugins are still enabled automatically. In the same release, the Discover tab of `/plugin` began pinning plugins whose relevance signals match the current directory, annotating them "suggested for this directory".